A boutique hotel group has an agent suggest room rates on the hour, and a separate script publishes the suggestions at five past. Several times a day the script finds nothing new and publishes stale prices.

The hourly job is a scheduled deployment in Claude Managed Agents (beta header `managed-agents-2026-04-01`), where every cron firing creates an agent session. Firing is jittered to spread load, by up to 15% of the interval between runs (5-second floor, 9-minute cap). An hourly deployment can therefore fire as much as 9 minutes after its listed time, so at five past the session may not exist yet.

A downstream deadline must not assume the timestamps in `upcoming_runs_at`, which show only the configured schedule. The publishing step should follow the real session. Each successful deployment run record carries a `session_id`, and that session can be tracked through the event stream or webhooks.